Teaching Claude a workflow a single time and having it followed consistently afterward is the purpose of one Anthropic feature. Repeatable tasks such as document creation or research processes are among the things that power users automate this way, according to Anthropic's January 29, 2026 article on the subject. The feature is called Skills, and Anthropic summarized it in one sentence: "Skills let you teach Claude your workflows once and apply them consistently."